**Before a Claude Tag gateway attaches your credential**

A request's path can't be trusted by the gateway you run in front of internal services for Claude Tag. Look at the precise address about to be called and verify that it still leads to your own service. Verify also that the service will interpret it as a route permitted to the requesting agent (Claude's identity in that Slack channel). Your credential goes on only after both hold. The Claude Tag token must never travel further downstream, so your credential takes its place in the `Authorization` header.